A static-site theme editor lets Claude change template files. Its Python handler passes whatever location Claude names straight to `open()`, so a value such as `../../settings` would reach outside the theme folder.

With the Claude API's text editor tool (`text_editor_20250728`), `path` is untrusted model output. Every file operation is confined to a fixed project root, and `open()`, `writeFile` or `unlink` is never called on the raw value. Before any command executes, the handler resolves the path to canonical form with the language's built-in path utilities and verifies that it stays inside the root:

```python
from pathlib import Path
root = Path("/srv/theme").resolve()

def confine(path):
    target = (root / path).resolve()
    if not target.is_relative_to(root):
        raise ValueError("path escapes project root")
    return target
```

Escapes to reject include `..`, symlinks and absolute paths outside the root. The handler must also reject URL-encoded traversal like `%2e%2e%2f`.